**An add-in session with no recorded app**

Some local sessions (Claude Enterprise sessions on users' machines) reach the Compliance API without a record of the specific app. Such a session may belong to Claude for Microsoft 365, but it may also belong to the Claude add-in for Google Docs, Google Sheets, or Google Slides. No other response field settles the question, so a report that files it under Microsoft 365 can be wrong. The ambiguous case looks like this:

```json
{ "product_surface": "office_agents" }
```